Three suppliers left to choose their own layout send back bids in three shapes. The buyer must then normalise them manually, and any comparison that follows is in part something the buyer rebuilt. That argument is why the `supplier-quote-request` skill in Anthropic's Claude for Manufacturing plugin ranks a mandated bid structure as the highest-leverage line in an RFQ (request for quote) package. The skill directs Claude to `reference/bid-comparability.md` for this step.